**Sending a prompt string to claude-2.1 and getting text back**

Both the keyword step and the final answer in the Claude Cookbook recipe "Retrieval-augmented generation using Pinecone" (February 18, 2024) need a way to pass in a prompt and receive Claude's text. The recipe, which targets the older claude-2.1 model, uses the `anthropic` Python library's `client.completions.create` method for this, sets `max_tokens_to_sample` to 1024, and reads the output from the response's `completion` attribute. That logic is wrapped in one function named `get_completion`.

```python
client = anthropic.Anthropic(api_key=ANTHROPIC_API_KEY)

def get_completion(prompt):
    completion = client.completions.create(model="claude-2.1", prompt=prompt, max_tokens_to_sample=1024)
    return completion.completion
```